Before writing any request code for a craft brewery's batch-planning assistant, a developer lists the settings that her Messages API calls depend on. The assistant will call fermentation-log tools on servers inside the brewery's network, and she wants to know which beta flag the private connection uses and what its data retention status is.

That connection is an MCP tunnel on Claude Platform, which joins a workspace to private Model Context Protocol (MCP) servers. Its beta header is:

```
mcp-client-2026-11-21
```

On retention, MCP tunnels are not eligible for zero data retention (ZDR). The feature is a research preview on the Claude API, provided "as-is" without uptime, support or continuity commitments, and access is by request at https://claude.com/form/mcp-tunnels.